Priya maintains a tenant help desk for a property management company. Its backend reaches Claude through Anthropic's Python library, and she is trying to work out which revision of the API her calls are speaking and how to move to the newer one.

The answer lies in her installed SDK. With an Anthropic SDK, requests use the Claude API version that was current when that SDK's major version was released. Moving from `2023-06-01` to `2026-10-21` therefore means upgrading to the first SDK version that uses it.

For Priya, that is version 2.0.0 of the Python `anthropic` package. Other languages have their own first versions: `@anthropic-ai/sdk` 1.0.0 for TypeScript, `Anthropic` 13.0.0 for C#, Go SDK 2.0.0, `com.anthropic:anthropic-java` 3.0.0, PHP `anthropic-ai/sdk` 1.0.0, and the Ruby `anthropic` gem 2.0.0. She should ship the upgrade along with her fixes for the breaking changes.